**Pointing an agent at the right project**

Before every run, Callum's CI script changes directory and edits global environment variables so that his Python agent works on the correct repository. He would prefer to pass this context as configuration.

`ClaudeAgentOptions` in the Python Agent SDK has environment fields for it: `cwd` and `cli_path` (string or `Path`), `settings` (string), `add_dirs` (a list of paths), `env` (a dict of strings), `extra_args` and `setting_sources`. Three extension fields add capabilities: `agents` is a dict of `AgentDefinition` values, `plugins` is a list of `SdkPluginConfig`, and `skills` is either a list of strings or `"all"`. The boolean flags `include_partial_messages`, `include_hook_events`, `forward_subagent_text` and `verbatim_prompts` all default to `False`, so each stays off until he enables it.

```python
from claude_agent_sdk import ClaudeAgentOptions

options = ClaudeAgentOptions(
    cwd="/builds/storefront",
    add_dirs=["/builds/shared"],
    env={"APP_ENV": "ci"},
    skills="all",
)
```